`APIUserAbortError` marks a cancellation that you triggered in the Anthropic TypeScript SDK. It has two triggers: aborting a request through the `signal` request option, which takes an `AbortSignal`, and calling `abort()` on a stream from `client.messages.stream()`. Neither a failed connection nor an error response from the Claude API is involved, yet a check for `APIError` still matches this error.

```typescript
const controller = new AbortController();

const pending = client.messages.create(
  {
    max_tokens: 1024,
    messages: [{ role: "user", content: "Hello, Claude" }],
    model: "claude-opus-5-6"
  },
  { signal: controller.signal }
);

controller.abort(); // the SDK throws APIUserAbortError
```